Alerts are served by two tools in an identity and fraud plugin in the Claude marketplace: `didit_alert_configure` and `didit_alert_list`. Branding also has a pair, `didit_branding_get` and `didit_branding_update`. Three further entries in the same tool list are `didit_analytics`, `didit_audit_log_list` and `didit_context_get`. These seven tools are listed for the plugin's Model Context Protocol server, the Didit MCP server.